To keep people from switching Claude on or off by hand, or from altering the guest policy, a Claude Enterprise organization using the beta Claude Tag API can rely on Claude Tag read-only mode. Manual edits to `enabled` and `guest_policy` are always refused while that mode is on. Its setting rules reach the Slack defaults (Claude Tag's **Slack** page in claude.ai) as well as workspaces, channels, and group direct messages.